Budget season has arrived at a commercial bakery chain, and the FinOps lead asks a developer for totals: how much Claude was used and what it cost. The developer's first idea is to page through individual activity records with the Compliance Access Key already in hand and add them up.

Anthropic offers two APIs made for this question: the Claude Enterprise Analytics API and the Claude Code Analytics API. Both return aggregated usage and cost figures for IT, FinOps, and platform teams. The Compliance API instead returns per-event records for security, legal, and compliance teams. One planning detail matters here: the analytics APIs use different keys from the Compliance API and are provisioned separately. The developer therefore arranges analytics access as its own step rather than assuming the existing key carries over.